**I'm new to this. What tools do I actually get if I add Rapid7 Bulk Export to Claude?**

You get eight tools. Rapid7 Bulk Export is a Claude marketplace plugin for exporting Rapid7 InsightVM vulnerability data and analyzing it with SQL, and its listing names the tools as follows:

- `start_rapid7_export`
- `check_rapid7_export_status`
- `download_rapid7_export`
- `load_rapid7_parquet`
- `query_rapid7`
- `get_rapid7_schema`
- `get_rapid7_stats`
- `list_rapid7_exports`

All eight names contain `rapid7`. Four of them have "export" in the name (start, check status, download and list), and the remaining four are `load_rapid7_parquet`, `query_rapid7`, `get_rapid7_schema` and `get_rapid7_stats`.